Designer Luca is sketching Canopy's "new project" form and needs to know what a project stores and what limits apply.

The Canopy build plan (`prompts/canopy/BUILD_PLAN.md` in the archived repository anthropics/riv2025-long-horizon-coding-agent-demo) specifies a JIRA-like app and describes the project entity with these fields:

- `id`: a uuid
- `key`: unique, uppercase, at most 10 characters, such as "CAN" or "PROJ"
- `name`: required, at most 100 characters
- `description`: optional, markdown supported
- `leadUserId`: the project lead
- `defaultAssigneeId`: optional, auto-assigns new issues
- `issueCounter`: a number for generating issue keys like CAN-123
- `createdAt` and `updatedAt`: dates
- `color`: a hex color for visual identification
- `icon`: an emoji or icon name
- `isArchived`: a boolean
- `settings`: an object for workflow customization and permissions

This list is human-readable context; the canonical definitions are the Zod schemas in `shared/src/schemas/project.ts`.